**`MAVEN_ARGS` from srt's `windowsProfileReadEnv`**

`windowsProfileReadEnv`, the Anthropic Sandbox Runtime function (Windows alpha) that returns variables directing tools to the user's config files, gives Maven 3.9+ this `MAVEN_ARGS` value:

```
-s <settings.xml> -Dsettings.security=<settings-security.xml>
```

It carries no quotes, because `mvn` expands the variable unquoted. A path containing whitespace or a character the launchers treat specially is written with its 8.3 names. If no such name is free of those characters, the variable is withheld, and `srt-win profile status` explains why under `env_withheld`. Older Maven versions need `-s` on the command line.